# Questions administrators ask about moving profile-managed Claude Desktop devices to the Enterprise Admin Console

These answers concern devices with a managed profile, meaning Claude Desktop configuration deployed as a macOS configuration profile, a Windows registry policy, or a Linux managed settings file. Moving such a device needs Claude Desktop 2.37337.0 or later.

**A user logged out but sees no "Or sign in with Claude.ai" option. What should change?**
Take `deploymentMode` out of the profile. Take `disableDeploymentModeChooser` out of two places: the profile and the bootstrap server's response.

**Our MDM redeploys the old profile. Will moved devices revert?**
No. A moved device stays on the console's configuration at later launches, and deploying the profile again doesn't change that. The exception is the procedure for returning a fleet to MDM.

**How long does a device keep opening the console's configuration?**
Until its user signs out or switches away.

**Can users switch back to the old configuration themselves?**
Yes, as long as the profile still contains its inference provider and bootstrap keys. They can do it from the account menu or from the sign-in screen. Remove those keys from the profile once the device has moved.

**We turned on "Require this organization in Claude Desktop". Does that hide the profile?**
It doesn't. The profile still appears in the **Which organization do you want to work in?** question, so removing the inference provider and bootstrap keys remains necessary.